Tokens at a warehouse-robotics firm tuck the location inside an object: `"device": {"site": "north"}`. The developer of a fault-report summarizer wants only two sites to obtain Claude API credentials, and a plain name-equals-value check cannot reach that inner field.

In a Workload Identity Federation rule, which decides whether Anthropic exchanges a JWT for an access token, the `claims` matcher handles only top-level claims with exact string values. Nested, numeric, boolean or complex claims such as lists and maps need the `condition` matcher, written in Common Expression Language (CEL):

```text
claims.device.site in ["north", "east"]
```

Treat the expression as a security boundary. If it evaluates to `true` for more inputs than intended, it grants broader access than intended. Whenever the static matchers (`subject_prefix`, `audience`, `claims`) can state the constraint, prefer them. A top-level `"site": "north"` string would need only `claims`.